# Questions and answers: exposing your own server through an MCP tunnel

These answers are for a user who already runs an MCP server and wants Claude to reach it through an Anthropic MCP tunnel, set up with the `/create-docker-mcp-tunnel` command from the mcp-tunnels plugin. The "upstream" is that server, and mcp-proxy is the Anthropic container that forwards requests to it.

**What address format does the proxy accept?**
It takes `scheme://host:port`, for example `http://wiki-mcp.internal:8080`. The port is mandatory. A path is not allowed in the upstream value, and the proxy rejects one at config load.

**Where does the path go, then?**
It goes in the URL that the caller uses. In a Messages API request the host is `<subdomain>.<tunnel-domain>` and the path is whatever the upstream serves. For the plugin's sample route `echo`, the `mcp_servers` entry is `{"type": "url", "name": "echo", "url": "https://echo.<tunnel-domain>/mcp"}`, paired with `{"type": "mcp_toolset", "mcp_server_name": "echo"}` in `tools`. The request also needs the header `anthropic-beta: mcp-client-2025-11-20` and an API key for the workspace where the tunnel was created.

**Can the upstream be a public or loopback address?**
Not by default. As an SSRF (server-side request forgery) safeguard, mcp-proxy refuses both. The upstream must be reachable from the proxy container and resolve to an RFC1918 private address in `10/8`, `172.16/12` or `192.168/16`.

**How should a containerized server be attached?**
Its service is added to the tunnel's `docker-compose.yaml`, which puts it on the same Compose network as the proxy.

**Is the resulting stack hardened?**
No. The quickstart keeps things minimal for fast local testing. For a hardened single-host deployment, with a non-root user, read-only rootfs, `cap_drop: ALL` and `no-new-privileges`, the command points to the documentation page "Deploy with Docker Compose".